After deploying a proxy address in the Claude Code policy file, Ingrid from desktop support finds that inference uses the new proxy, while app sign-in and `pip` commands in tasks behave as before.

In Claude Desktop on 3P, proxy variables in Claude Code managed settings reach only the agent process, the Claude Code engine that runs sessions. They don't affect the app itself, the sandboxed shell where task commands execute, or other traffic that bypasses the app proxy. To change the proxy for the app, and for the shell on macOS and Windows, Ingrid pins one with `egressProxyUrl` or `egressProxyPacUrl`.

Claude Desktop 20.24353.0 or later has one exception. While a proxy is pinned, the managed variables also apply to the Git fetches and pushes that the app itself makes for local Code sessions. If Git can't reach a host through the proxy, she lists that host in `NO_PROXY`.